**Remove Workspace From Service Account is idempotent**

Remove Workspace From Service Account (`DELETE /v1/organizations/service_accounts/{service_account_id}/workspaces/{workspace_id}`), part of the Claude API's beta organization API, performs an idempotent removal. This means that the call returns 200 even if the service account's membership in the workspace was already removed. A 200 status therefore does not show that this particular request was the one that ended the membership. Archived workspaces behave differently and return 400.